**Single-tenant Entra apps and older Claude Office add-in builds**

Updating to the latest add-in version is the fix when a single-tenant Entra app meets an old Claude Office add-in build, and no manifest change works around it. Old builds request tokens against the `/common` authority, whereas newer ones pick a tenant-specific authority on their own once `graph_client_id` is set. The single-tenant app can be the one in `graph_client_id` or the `entra_scope` resource app. Anthropic's claude-for-msft-365-install debug command lists the resulting error as `AADSTS50194: …not configured as a multi-tenant application` / `Use a tenant-specific endpoint`.